**Q: What fast smoke tests can tell me whether a Zoom Meeting SDK web embed is basically healthy?**

The Zoom plugin in Anthropic's knowledge-work-plugins repository includes a set of "Quick Probes" in its Meeting SDK Web Client View 5-Minute Preflight Runbook. There are three. The first checks that initialization and authentication succeed before any attempt to join or start a meeting. The second checks that the join/start flow completes once on the target platform without stale state. The third checks that the core media controls, which are audio, video and share, respond to the events you expect. They are part of a preflight meant to be run before deep debugging.